New hires at Ivan's agency often run the team's pull request shortcut in Claude Code and forget to type a number after it. He wants them to see instructions when that happens.

The command-development skill of Anthropic's plugin-dev plugin gives four pieces of advice on argument handling in slash commands, which are Markdown files containing prompts. Check for required arguments in the prompt, suggest defaults when arguments are missing, explain the expected argument format, and consider missing or invalid arguments. Its example tests `$1`, the placeholder for the first argument:

```markdown
---
argument-hint: [pr-number]
---

$IF($1,
Review PR #$1,
Please provide a PR number. Usage: /review-pr [number]
)
```

The example has one branch that reviews the pull request when a number is present, and another that shows a usage message when none is given. The `argument-hint` line documents the expected value for autocomplete.